Complex analysis, standard workflows and fast, simple commands are matched to `opus`, `sonnet` and `haiku` respectively in the command-development skill of Anthropic's plugin-dev plugin. A Claude Code slash command that sets none of these runs on the model inherited from the conversation. To choose one, the author writes the string in the YAML frontmatter at the top of the command file, as in `model: sonnet`. The field that controls this is `model`.